A two-person studio sells a Mac app for music teachers, and the lead developer wants lessons to happen inside the app window so that students do not have to switch programs. She asks whether Anthropic's plugin collection has anything for putting video meetings into a native Mac application.

It does. The partner-built Zoom plugin in the GitHub repository anthropics/knowledge-work-plugins contains a skill named `zoom-meeting-sdk-macos`, defined at `partner-built/zoom-plugin/skills/meeting-sdk/macos/SKILL.md`. Its stated purpose matches her goal: "Use this skill when building macOS apps with embedded Zoom meeting capabilities." It works with the Zoom Meeting SDK for native macOS apps.

To get it, she installs the `partner-built/zoom-plugin` directory as a local Claude plugin. The plugin's manifest is `.claude-plugin/plugin.json`, and the plugin as a whole helps with planning, building and debugging Zoom integrations.